**Seeing `a migration still waits for {lock}` over and over in self-hosted Claude Managed Agents. A colleague says to kill whatever holds the lock right away. Agree?**

Only if waiting isn't an option. When the migration log repeats that line, or `the database ended a migration's wait for {lock}`, some other transaction is blocking the schema migration. The better choice is to let that transaction finish, because ending it discards the work it hasn't committed.

If you do have to end it, pass its process ID to this statement:

```sql
SELECT pg_terminate_backend(<pid>);
```

The `pid` comes from the log line, or from `pg_blocking_pids(pid)` on the waiting migration's row in `pg_stat_activity` when the line lacks one. On either path, wait until the migration's Kubernetes Job finishes or fails, then run `helm upgrade` again.